A junior systems administrator finds a complete locked-down configuration for Claude Code and is tempted to paste it onto every company laptop as it stands. Her manager asks whether it was meant to be used that way.

It was not. Anthropic's AI-native SDLC playbook (Louis Claxton, August 21, 2026) presents its worked example, "Managed settings for a regulated enterprise," as "a starting point to tailor, rather than a recommendation to copy." Managed settings are the ones a platform team deploys via MDM or the admin console, and engineers cannot edit or override them.

The playbook gives two reasons for tailoring. Every deny trades against capability: the example denies `WebFetch` and `Bash(curl *)`, for instance. The right balance also depends on the data classification of the repo. The settings reference at code.claude.com/docs/en/settings documents every key, including the managed-only ones.